**Servers in the Linux sandbox and refused Bash commands**

Only the command that started a server can reach it in Claude Code's sandbox on Linux, and Claude's sandbox instructions have spelled this out since Claude Code 2.1.326. That release made two other Bash changes. Certain commands now prompt before running, or are refused when nobody is available to answer, through improved permission checks. Sandbox protections for Bash were improved across macOS, Linux and WSL.